**Q: Building a triage step: a message arrives, Claude labels it, my backend branches on the label. Which part of Claude Platform is meant for that?**

That job fits structured outputs, the feature that makes a response follow a JSON schema you send with the request. Because the classification arrives as JSON matching your schema, the label sits in a named field that your backend can read and act on.

Customer feedback is a typical case. For a comment like "Great product, but the delivery was slow," you can define a schema with `category`, `confidence`, `tags` and `sentiment`, send it with a request to a supported model such as `claude-opus-5-6`, and then branch on `category` or `sentiment`. The same approach applies to other content you need to sort into categories.